**Q: I'm about to write regexes against the `error` text in my Claude Code tool-failure hook. How stable is that string?**

Mostly it isn't, so keep the parsing narrow. The `error` string in `PostToolUseFailure` input is generally the same text that Claude receives as the failed tool's result, and its format varies with the tool and the kind of failure.

Three things are suitable to key on: the `tool_name` field, the `is_interrupt` field, and the `Exit code N` first line of `error`. In `"Exit code 1\nError: Cannot find module 'express'"`, branch on `Exit code 1` and treat what follows as display text. You can log the remainder or show it in an alert, but it has no stable format to build logic on.